**Code review: a Docker Compose repair script for self-hosted Managed Agents**

A teammate drafted these commands to bring back risk detection, the feature that checks agent sessions and flags risky ones. It had disappeared from the console of a self-hosted Claude Managed Agents server on Docker Compose.

```bash
docker compose restart cma-server
docker compose up -d
docker compose logs migrate cma-server
```

**Comment 1: move the log command to the top.** The server log should be searched before the server is restarted, and this draft reads it last.

**Comment 2: the migration commands are reversed and unconditional.** Running the migration again is the fix when the startup log contains `the database has not applied`. On Docker Compose, `up -d` comes first and the restart second:

```bash
docker compose logs migrate cma-server
# Continue only if the startup log has "the database has not applied"
docker compose up -d
docker compose restart cma-server
```

**Comment 3: state which terminal is allowed.** Anyone who runs `docker compose up` needs a terminal with no `ANTHROPIC_`, `CMA_`, `SSL_CERT_`, or proxy variables set. The command also needs the same `COMPOSE_FILE` value or `-f` options that started the stack, so add those if the deployment used them.

**Comment 4: two causes are not covered.** The installed release might not include risk detection, and then the fix is an upgrade. The feature might also be switched off. If the settings file has `risk_detection.serve` set to `false`, remove the setting and apply the change. If `.env` sets `CMA_RISK_DETECTION__SERVE`, delete that line and follow the Docker Compose restart step for the server.